When a request that it does not know reaches a legacy Model Context Protocol (MCP) server ahead of the `initialize` handshake, the outcome depends on the implementation. The `server/discover` probe that stdio clients send under specification 2026-07-28 can meet this situation. One server may stay silent, and another may return an error of its own choosing. Among servers that do reply, the JSON-RPC codes commonly seen are `-32601` and `-32602`.